Dozens of trivial remarks from automated reviewers have worn down a mobile developer, who now skims past them and fears that five reviewing agents would multiply the noise. The `review-pr` command in the GitHub repository anthropics/claude-code-action, which reviews a pull request with five subagents (separate reviewing agents for key areas), filters feedback at two points. Its file, `.claude/commands/review-pr.md`, says: "Instruct each to only provide noteworthy feedback. Once they finish, review the feedback and post only the feedback that you also deem noteworthy."

The first filter applies to the subagents, since Claude is told to ask each of them for noteworthy feedback only. The second applies after they finish, when Claude is told to go through what they returned and post only the items it also judges noteworthy. Under these instructions, a comment has to pass both checks before it is posted.